**Label data that exceeds what Anthropic's read allows (Inference hooks file checks, beta)**

Anthropic's read of Microsoft Purview labels has a bound of its own, unrelated to the file size limit that the organization sets. An upload can hit it when its label data, or the structure containing that data, needs more than the read permits. The AI security server that a Claude Enterprise organization runs for Inference hooks learns of this from the upload request, called a file frame: `sensitivity_labels` has the `type` `unreadable`, and its `reason` is `too_large`.